Diego has been messaging every colleague in his Model Context Protocol (MCP) working group one by one, collecting a yes from each before moving a small proposal forward. Half of them never answer.

Lazy consensus, the first decision step in an MCP working group, removes that chore. The proposal is announced with a clear deadline: at least 5 days for minor items and 10 days for significant items. Silence is consent, and if no block is raised by the deadline the proposal is accepted.

Dissent has a defined form. Any WG Member, meaning a sustained contributor holding that tier in the group, may block with a documented objection. The objection must propose alternatives or clear criteria for resolution, so a bare "no" does not meet the rule. For his minor item, Diego needs a deadline at least 5 days away.